`ant` is the official command-line interface (CLI) for the Claude Platform. It makes the Claude API available from a terminal. With `ant`, a user can send messages to Claude, manage agents and sessions, and upload files. Its coverage extends to every endpoint of the API, so any API call can be written into a script. Commands such as `ant messages create` and `ant models list` show its general form.